A graduate student in public health knows some Python but has never asked Claude to generate a file through the API. He opens a repository folder with three notebooks and wonders which one assumes the least.

In the Claude Skills Cookbook, part of Anthropic's anthropics/claude-cookbooks repository, the place to start is Notebook 1, "Introduction to Skills", at `notebooks/01_skills_introduction.ipynb`. It teaches the fundamentals of Skills, the packages of instructions, code and resources that give Claude specialized capabilities, with quick-start examples. The notebook covers the Skills architecture, setting up the API with beta headers, creating a first Excel spreadsheet, generating PowerPoint presentations and exporting to PDF. After installing the dependencies and adding his API key, the student launches Jupyter from the `skills` folder and opens that notebook:

```bash
jupyter notebook
```